**Runbook: stopping a Message Batch from a Ruby console**

*Scope.* This runbook is for an on-call engineer who needs to halt a Claude API Message Batch (many message requests submitted as one job) using the Claude Ruby SDK. It assumes `client` is available in the console.

*1. Get the batch ID.* A batch can run for up to 24 hours, so the submitting program should have stored the `batch.id` it received from `client.messages.batches.create`. Look there first and assign the value to `batch_id`.

*2. List batches if you need to see what exists.* `client.messages.batches.list.auto_paging_each` iterates over the batches.

*3. Cancel.*

```ruby
client.messages.batches.cancel(batch_id)
```

*4. Account for every request.* When the batch's `processing_status` is `:ended`, read the entries and sort them by outcome. Each `entry.result` has one of four types, `:succeeded`, `:errored`, `:canceled` or `:expired`, and the report should handle all four.

```ruby
client.messages.batches.results_streaming(batch_id).each do |entry|
  result = entry.result
  case result.type
  when :succeeded
    puts "[#{entry.custom_id}] #{result.message.stop_reason}"
  when :errored
    puts "[#{entry.custom_id}] #{result.error.error.type}"
  else # :canceled or :expired
    puts "[#{entry.custom_id}] #{result.type}"
  end
end
```

*5. Record errors accurately.* In the `:errored` branch, `error` appears twice on purpose. The error type is nested, and its full path is `result.error.error.type`. Copy that value into the incident notes together with the `custom_id`, the label given to the request at submission.